**Midway through a rollback:** Dispatchers are down and the sandbox pods are gone on my self-hosted Claude Managed Agents cluster. How do I halt the servers and know that they've really exited?

**Answer:** Scale the server Deployment to zero, then wait for its pods to be deleted:

```bash
kubectl -n cma-server scale deployment/$server --replicas=0
kubectl -n cma-server wait --for=delete pod -l anthropic.com/role=server --timeout=90s
```

Here `$server` is the name of your server's Deployment, so set it before you run these. The second command watches the pods labeled `anthropic.com/role=server` and has a 90-second timeout. After this step comes deploying the server chart from the old release's archive.